"Performance review administrator" is a Claude Academy use case in the HR category, listed at about 10 minutes. It shows an HR administrator how to use Claude Cowork to turn the company's performance framework into a skill named /manager-review. A skill here is a reusable process that Claude follows, and once this one is published, every manager runs it when preparing reviews.